**Q: My MCP client lists a tool as `zoom-mcp:recordings_list`, but the Zoom plugin's tool reference just says `recordings_list`. Which name is the real one?**

The raw server name, `recordings_list`. The Zoom plugin (`partner-built/zoom-plugin` in the anthropics/knowledge-work-plugins GitHub repository) bundles MCP servers, connectors that expose Zoom tools to Claude, and its tool reference says to treat raw server tool names as authoritative. Some MCP clients add a namespace in their UI, which is how you get `zoom-mcp:recordings_list` or `zoom-docs-mcp:create_file_with_content`.

The reference was built from the documented and observed tool surfaces of two endpoints:

```
https://mcp-us.zoom.us/mcp/zoom/streamable
https://mcp.zoom.us/mcp/docs/streamable
```